**Unseen work and lost prompts during a move to the background**

Work continuing out of sight was a risk in Claude Code before v2.1.296 whenever input coincided with a session moving to the background, where agent view (research preview) lists it. Responses and shell commands carried on invisibly, a prompt sent immediately after `←` could execute twice with the repeat hidden, and text typed during still-running `SessionStart` hooks vanished without being sent or recorded in history. With v2.1.296, Claude Code stopped such input or left it unsent and preserved the text in prompt history. The change covered both ordinary prompts and `!` shell commands.